There is a two-second sleep in a garden-irrigation planner's backend. Its author added it after the call that starts the agent with three opening messages, on the guess that those messages might not be saved yet when the next line reads the history.

The sleep can go. In Claude Managed Agents, events passed as `initial_events` when creating a session are handled before the create response returns. Each one is validated, receives a server-assigned ID and is persisted, in the order of the list. Once the response arrives, `sessions.events.list(session.id)` can read them back.

The result is exactly what would happen if the same events were posted to the send-events endpoint immediately after creation. The per-event content rules match that endpoint too, so the code that builds a later `user.message` can also build the opening ones.